**Letting a hook know which model is running**

Bongani wrote a script that logs every tool Claude uses in his data-pipeline project, and another that runs when Claude stops. He wants each log line to show the model and how large its context window is. His workaround was to hard-code both values, which went stale whenever he switched models.

His scripts are Claude Code hooks, which run at set events and receive input describing the event. Version 2.1.345 (December 10, 2026) added two fields to what tool, permission and Stop hooks receive:

```
model
context_window.context_window_size
```

The first field gives the model, and the second gives the size of the context window, the space that holds the conversation. On 2.1.345 or later, Bongani deletes his hard-coded values and reads these fields from the hook input. The addition was stated for tool, permission and Stop hooks.